# Managing internal numbers and call-out countries in Zoom SIP Connected Audio

To list, add, update or delete internal numbers, the Zoom plugin's granular OAuth scope reference gives the actions `read`, `write`, `update` and `delete` on the resource `internal_numbers`. To list, add or delete internal call-out countries, it gives `read`, `write` and `delete` on `callout_countries`, with no update endpoint shown. The reference is `granular-scopes.md` in the partner-built Zoom plugin for Claude, repository anthropics/knowledge-work-plugins. All seven scopes start with `sip_connected_audio:` and come in `:admin` and `:master` forms.

```
sip_connected_audio:update:internal_numbers:admin
sip_connected_audio:write:callout_countries:master
```